**I'm new to the FeatPaper plugin for Claude and just want to try making a report. Am I right that I can create it and download the file without logging in?**

Yes, that's right. According to its Claude marketplace listing, the FeatPaper plugin lets you create documents and download files without a login. It makes documents and reports as PDFs in both desktop and mobile forms, so producing a report and saving the file are both open to someone who hasn't signed in. The login requirement applies to the plugin's other job, which is registering documents on FeatPaper. In the listing's words, "registering uploads requires login", so you need to log in once you want the report registered there.